An engineer at a travel booking company keeps a ledger of which Claude projects have been removed. A delete fails with "sessions attached to it that this API cannot delete", her job resends it every few minutes, and she wonders whether each attempt strips out part of the project.

It does not. When `DELETE /v1/compliance/apps/projects/{project_id}` in the Claude Compliance API returns this 409 for a project in the new projects experience, that request deleted nothing. Sessions that an earlier request for the same project deleted stay deleted, so the project may already hold fewer sessions than it once did.

Resending on a timer does not help either, because a retry returns the same response until the cause is removed. Her job should stop retrying and resend only after the blocker, such as a thread connected to the owner's computer, is cleared.